**Q: My company is about to start using the Claude API. Is the data processing agreement a separate contract that I have to request from Anthropic?**

No request is needed. The document you mean is Anthropic's Data Processing Addendum, usually shortened to DPA, and it is automatically incorporated into Anthropic's Commercial Terms of Service. This arrangement is for Anthropic's commercial products, such as the Claude API and Claude for Work, so the DPA arrives as part of the terms rather than as an extra contract. Accepting the Commercial Terms of Service also accepts the DPA.

One exception matters. If you access Claude via a third-party platform or service provider, your use of Claude in those cases is governed by that platform's terms of service.